**Is there anything hands-on in the Claude Academy lesson about AI roles, or do I only watch?**

There is an exercise. In "AI roles as Delegation outcomes", a lesson in the Claude Academy course "AI Fluency for Creative Work", the exercise "Where Your Practice Actually Sits" has two steps. You begin by mapping where AI actually shows up in your own practice. After that, you rehearse how a boundary could quietly be crossed. The lesson supplies five roles for describing those touchpoints: No AI, Consultant, Tool Builder, Co-Creator and Medium. Its reflection questions then return to the map you made.